**My conversation store saves only the text of each Claude reply, and I rebuild the history from that. Is that OK on Claude Haiku 5.5?**

No. Claude Haiku 5.5 is a model with preserved thinking, as are Claude Sonnet 5.5, Claude Opus 5.5 and Claude Fable 5.2. On these models, send assistant turns back exactly as you received them, thinking blocks included. Dropping the thinking blocks can make the request fail, or it can cost more output tokens.

Change the store so that it keeps each assistant turn whole. One case is handled differently: turns kept after a server-side compaction's summary follow their own rules on whether their thinking is sent back or removed.